**There's a `server_tool_use` block in my history with nothing after it. Is that what's breaking my next request?**

It's related. A server tool is still waiting to run when its `server_tool_use` or `mcp_tool_use` block has no result block. If the Claude API answers with `was found without a corresponding ... block`, your follow-up request is keeping that waiting tool from running.

Read the error message and the previous `stop_reason`, and take the first case that matches:

1. The message ends with ``but no `<name>` tool was provided`` or `is not available after the last message`: the request no longer defines the tool.
2. The previous `stop_reason` was `tool_use`: your user message had content after the `tool_result` blocks.
3. The previous `stop_reason` was `pause_turn`: you added a user message.